Three weeks into a new role as engineering lead, Tomás wants one dependable place for his team's rules about what automated reviewers should flag. Some teammates suggest keeping the rules on a long-lived `develop` branch, and others want a copy on each feature branch.

The recommended setup for Code Review is simpler. Keep `REVIEW.md`, the file of instructions for reviews alone, at the repository root on the default branch, and protect that branch. Copies on feature branches don't help, because Code Review never reads `REVIEW.md` from a pull request's own changes.

Tomás adds the file, merges it into `main` (his default branch), and turns on protection. On the default branch, Code Review accepts either a classic branch protection rule or a qualifying ruleset. With that in place, reviews honor root-file instructions that lower severity, exclude paths, or cap nit comments.